**The Organizations page in the Claude for Government tenant admin portal**

The Organizations page gives tenant administrators of Claude for Government three capabilities. It lists every organization that belongs to the tenant, it opens the admin view of any one of them, and it is where new organizations are created. Like the rest of the tenant admin portal, it can be opened only by tenant administrators.